**Where a span named `anthropic.test` comes from**

To learn how a telemetry destination answers a delivery, an organization can have the Claude API send it a single span called `anthropic.test`. A telemetry destination is an OpenTelemetry destination registered for the organization. The span carries the destination's registered headers, goes out one time without retries, and the API reports what the destination answered. The request that triggers it is Test a Telemetry Destination:

```
POST /v1/organizations/telemetry_destinations/{destination_id}/test
```